**Cost per request was still dropping nicely in my `/claude-api hillclimb` run, yet it halted and sent me a report. I picked "until plateau", so why stop now?**

Check your other metrics, because that mode has a second exit. Once you choose a goal, every other metric the eval records becomes a guardrail, which must not regress outside noise. A cost goal in `_state.json` looks like this:

```json
"goal": {"target": "cost_usd", "direction": "lower", "hold": ["accuracy"]}
```

"Until plateau", the recommended mode, runs until the target improves by less than the threshold delta for at least three consecutive rounds, or until a guardrail metric regresses outside noise. Either event ends the loop with a report. If accuracy fell by more than noise, the loop stops even though cost has not flattened yet.